**Identical content is the condition for a cache hit in Claude**

When a follow-up request to Claude differs from the earlier one somewhere in the portion that was cached, Claude does not use the stored work for that portion. The match has to be exact, and it runs from the start of the request through the marked block itself. Content placed later in the request lies outside the comparison and can vary. The marked block that sets this boundary holds the cache breakpoint, the `cache_control` field used by Claude's prompt caching, and everything up to it is what gets cached.